Some side tasks in Claude Code fill the conversation with output that never gets looked at again, such as research that opens file after file to produce a few key findings. Such work can run in a separate, isolated context, with only a summary coming back. The feature that does this is the subagent, which has a loop of its own and also serves for parallel tasks and for specialized workers.